# Checklist: leaving `mcp-client-2025-04-04`

The MCP connector is the beta feature that links the Claude Messages API to remote Model Context Protocol (MCP) servers through `mcp_servers`. Its `mcp-client-2025-04-04` version is deprecated. Work through these items to migrate.

1. **Replace the beta header.** Send `mcp-client-2025-11-20` where you sent `mcp-client-2025-04-04`.
2. **Strip tool settings from the server definition.** Remove `tool_configuration` from each `mcp_servers` entry.
3. **Add an MCPToolset to `tools`.** This object, of type `mcp_toolset`, now holds tool configuration and supports allowlists, denylists and per-tool settings.

An old `allowed_tools` list of `tool1` and `tool2` becomes these request fields:

```json
{
  "mcp_servers": [
    {
      "type": "url",
      "url": "https://mcp.example.com/sse",
      "name": "example-mcp",
      "authorization_token": "YOUR_TOKEN"
    }
  ],
  "tools": [
    {
      "type": "mcp_toolset",
      "mcp_server_name": "example-mcp",
      "default_config": { "enabled": false },
      "configs": {
        "tool1": { "enabled": true },
        "tool2": { "enabled": true }
      }
    }
  ]
}
```

4. **Read test failures carefully.** The error code `organization_mcp_servers_disabled` comes from an organization setting, **Allow access to the MCP connector**, being off. Editing the toolset won't clear it. While the setting is off, batch requests with `mcp_servers` return `errored` results too, and Claude Managed Agents sessions can't use MCP servers.
5. **Record the retention terms.** The connector sits outside ZDR (zero data retention) arrangements. Tool definitions, execution results and other data exchanged with MCP servers are kept under Anthropic's standard data retention policy.

If your old server entry had no `tool_configuration` at all, every tool was enabled, and the equivalent is an MCPToolset with neither `default_config` nor `configs`. An old `tool_configuration.enabled: false` maps to `default_config.enabled: false`.